The create-cowork-plugin skill, from Anthropic's anthropics/knowledge-work-plugins repository, builds a Claude Cowork plugin conversationally in five phases:

1. **Discovery**: understand what the user wants to build.
2. **Component Planning**: determine which component types are needed.
3. **Design & Clarifying Questions**: specify each component in detail.
4. **Implementation**: create all plugin files.
5. **Review & Package**: deliver the `.plugin` file.